**Q: I keep tabbing away while Claude Code works, then come back ten minutes later to find it was waiting for my approval the whole time. Can it make a sound?**

Yes, it can ring the terminal bell. Set `preferredNotifChannel` to `terminal_bell` in Claude Code's `settings.json`:

```json
{
  "preferredNotifChannel": "terminal_bell"
}
```

With that value, Claude Code rings the bell for notifications. A waiting permission prompt, which is the case you describe, is one such notification, and a finished task is another. Add the key to `~/.claude/settings.json` and it applies to every project you open. If the file already has other keys, add this line alongside them and keep the file valid JSON without comments.